**Q: Our test suite uses webmock, and we'd like to point the client at a different base URL without editing code. How early did the Ruby SDK allow that?**

Both arrived during the beta period, in version 0.1.0-beta.7 of the Anthropic Ruby SDK on 2025-05-15. That release enabled setting the base URL from an environment variable and added webmock support for testing. It made other client changes too: it raised the default connection pool size limit to a minimum of 99, exposed base client options as read-only attributes, and exposed recursive `#to_h` conversion. Since the exposed client options are read-only attributes, they let you inspect how a client is configured rather than reassign its options.